Otter's MCP Server, listed as Otter.ai in the Claude marketplace, provides tools for locating meetings and for accessing their content. A meeting can be found in three ways: by date, by participants, or by topics. The material that the tools give access to also comes in three forms, namely full transcripts, summaries and action items.